**Pre-flight checklist for the terminal before touching our Compose stack?**

*About to turn on the Files API for self-hosted Claude Managed Agents.*

Start by clearing three variables. If they stay set, Compose passes their values to your server, which uses them for its model calls.

```bash
unset ANTHROPIC_BASE_URL ANTHROPIC_API_KEY ANTHROPIC_AUTH_TOKEN
```

Two more items depend on your stack. With extra Compose files, list all of them in `COMPOSE_FILE`, including `docker-compose.yml` and any `docker-compose.override.yml`:

```bash
export COMPOSE_FILE=docker-compose.yml:docker-compose.egress.yml
```

With a custom project name, export that name as `COMPOSE_PROJECT_NAME`. Do all of this in the terminal where you run the Docker Compose commands. The Files API is in preview on self-hosted servers.